**Cheaper agent runs, different habits**

To trim spending, the creator of a board-game rules app turned her coding agent on Claude Sonnet 5.5 down to its `low` effort level. She expected shorter thinking. She also got a scoring patch that the agent never checked, and a long refactor that halted midway with a question for her.

Both symptoms follow from the setting. Effort controls how much Claude Sonnet 5.5 thinks, and lowering it also changes how the model completes agentic work. At `low`, it keeps thinking short and can skip verifying a change. At both `low` and `medium`, on long agentic tasks, it is more likely to stop and check in with the user before the work is complete.

For agentic coding on Claude Sonnet 5.5, the suggested start is `medium` for well-specified tasks and `high` for harder or longer ones. When early check-ins are the complaint, a higher level is the first thing to try.